**`sandbox_egress_restricted` error on Update RBAC Group**

`sandbox_egress_restricted` is an error code that the Claude API's Update RBAC Group endpoint (`POST /v1/organizations/rbac_groups/{rbac_group_id}`) can return. It comes with HTTP status 403, and it appears in the response body as the value of `error.details.error_code`. It is not the only possible failure, because the endpoint can also return the Claude API's general HTTP errors. Update RBAC Group changes a group's name and is available to Claude Enterprise organizations only.